A plant might hold its items and sales orders in NetSuite, reached through the live connector, while its work orders are only available from an export of its MES. Claude for Manufacturing can record that split because it names an authoritative source for each entity separately. The sample ERP scope section in the plugin's `onboarding` skill shows exactly this arrangement on its Source of truth line.